**Q: I keep tabbing back to check on my background agents. Can Claude Code tell me when one needs me?**

Yes, from Claude Code v2.1.198. Agent view, the research-preview screen opened with `claude agents`, began sending a notification through `preferredNotifChannel` in three cases: a background session needs input, finishes, or fails.

For automation, the same release made agent view fire the `Notification` hook with one of two types, `agent_needs_input` or `agent_completed`. A background session is a full Claude Code conversation that keeps running without a terminal attached, so you can work in another window until the notification arrives.